**Two rules match the same timestamps**

Before launching a genealogy assistant on Claude Opus 5.5, a developer exports request timestamps from a pilot. Two gaps in 20 last between 5 minutes and an hour, none beyond 20 minutes.

Counting gaps between consecutive requests is how to pick a prompt cache duration, 5 minutes or 1 hour. This pattern fits Anthropic's any-model rule for the 1-hour duration, and also the Opus 5.5 rule for a 5-minute cache kept warm with keep-alive requests (replays with `max_tokens: 0`). A rule naming the model takes precedence, so the warm 5-minute cache applies.

The choice belongs at the conversation's start. In Anthropic's test, the first 1-hour turn added to a conversation cached at 5 minutes re-wrote the whole prompt once: $0.80 USD at 100,000 tokens on Opus 5.5, against $0.02 USD of input for a cache-reading turn.